**Rolling out Claude Code in stages**

Anthropic's Claude Code communications kit gives administrators draft messages for introducing Claude Code, Anthropic's AI coding agent, to an engineering organization. Several of its pieces map onto the stages of a rollout.

A phased rollout begins with the pilot, or early-access, variant of the launch announcement. It goes only to the pilot cohort, the first wave of users. The message asks each person to use Claude Code on at least one real task that week and then post in `#claude-code-pilot` about what worked, what was annoying and what surprised them. That feedback decides how Claude Code reaches everyone else.

Once the launch is out, the administrator recruits champions. The kit suggests a direct message to the two or three people who are most active in the `#claude-code` channel. Its draft presents the role as low lift: champions mostly keep posting what they already post, and they get first crack at new features, a direct line to the Anthropic team and a short playbook.

Part 2 of the kit keeps momentum going with a tips and tricks campaign: twenty ready-to-paste Slack or Teams messages meant to drive feature activation after launch. All twenty share one structure, which is a hook, the payoff, a "try it now" prompt and a docs link. No order is required, because each message stands alone. An administrator can post one or two a week in `#claude-code`, or select the five that address the team's gaps. Every [bracketed placeholder] has to be replaced before a message is sent, and the kit treats all of its text as draft copy to be rewritten in the organization's own voice.